**A close reading of one Compliance API error message**

Claude Platform's Compliance API serves the messages of a local session (a session that runs on a user's machine) from `GET /v1/compliance/apps/sessions/local/{session_id}/messages`. For a page of a very large session, it can answer with a 400 `invalid_request_error` and this message:

```text
This page of the session's transcript is too large to read, and retrying will not help. If you are reading newest first (order=desc), read this session oldest first instead: omit the order and page parameters, then follow next_page.
```

*"Retrying will not help."* This holds for both sort orders, so the failed request is never resent. Asking for fewer messages through a lower `limit` is not a dependable way around the error either.

*"If you are reading newest first."* The advice is conditional. A client that sent `order=desc` switches this session to an oldest-first read: it drops `order` and `page`, then follows the `next_page` token from each response.

*What the message leaves unsaid.* A client that was already reading oldest first has no other direction to try. It keeps the pages it has read, records the session as incomplete, continues with the rest of its export, and sends the `request-id` response header to its Anthropic representative.

The sentences are written for people, and they might be reworded. A program should look for the value `transcript_page_read_limit_exceeded` in `error.details.error_code`. The type alone cannot identify the failure, because the other 400 responses also carry `invalid_request_error`. Since the local session messages endpoint is the only one that returns this error, the check belongs in the code that reads local transcripts.